**Q: The same failure keeps turning up in translated code. Does the Claude Code Migration Kit's code-migration skill just keep patching it?**

Not past the third sighting. Anthropic's skill states that "A failure seen three times is a rule bug", placing the fault in the migration rules rather than in the individual instances. At that point Claude is told to stop fixing instances, queue the amendment to the rulebook (`migration/RULEBOOK.md`) and propose regenerating the slice. Queuing fits one of the kit's standing rules, which keeps the rulebook read-only inside loops. The skill lists this among its constant behaviors, so it isn't tied to a single step.